An answer that restates its reference in other words, or that adds a code example and extra context, can still be right. One generated answer about streaming text in Python went beyond its reference with a practical code example and passed, because nothing in it conflicted with the reference and nothing critical was missing. That standard, meaning over exact wording, was the one Claude 3.5 Sonnet applied as judge in the recorded end-to-end evaluation of the Claude Cookbook retrieval augmented generation (RAG) guide, published in July 2024.